# Design note: an export tool that returns large files to Claude

Our connector's export tool hands Claude a file through a download target, the object in a tool's response that says where Claude gets one file. It relies on `io.modelcontextprotocol/files`, an experimental MCP extension.

**Credentials.** We considered `"include"`, which is allowed when the URL shares the connector's scheme, host, and port, and which makes Claude reuse the tool call's `Authorization` header. It would require that our MCP application itself serve the URL, since another application on that host would get the user's token. We would also have to verify that the token belongs to the user the target was issued to. We rejected it because exports are large, and under `"include"` Claude takes the whole file in one `GET` with no resuming. A future large upload has its own concern: it can arrive 20 minutes after the tool call with that call's token, which means `"omit"` if we can refuse the token by then.

**Signed URLs.** Targets set `credentials` to `"omit"` and carry a short-lived signature. The cloud role's temporary credentials that sign a URL must last at least as long as the URL. Each URL serves one file and only its download, because anyone holding it can use it until expiry.

**Logging.** Target URLs and headers never reach logs, traces, or error reports. The same holds for form fields, inline file data, and an upload's `requestState`.

**Calls that don't declare `download`.** The tool responds with no download target. Its `content` says that no file was delivered and, where possible, tells the user where to get the export. A tool that can't work at all without the download returns error `-32021` and doesn't run.